**Server tools on the Claude API: who runs the call**

Some tools on the Claude API are executed by Anthropic instead of by the developer's application. These are called server tools, and web search and web fetch are two examples. Although each does a different job, they have five mechanics in common: the `server_tool_use` content block, continuation after a `pause_turn` stop reason, turns that combine server tools with client tools, eligibility for Zero Data Retention (ZDR), and domain filtering.

When a server-executed tool runs, Claude's response records the call in a `server_tool_use` block:

```json
{
  "type": "server_tool_use",
  "id": "srvtoolu_01A2B3C4D5E6F7G8H9",
  "name": "web_search",
  "input": { "query": "latest quantum computing breakthroughs" }
}
```

The `srvtoolu_` prefix on the `id` separates this call from a client tool call, meaning a call that the developer's own code has to run.

A client `tool_use` block is a request for work, and the application answers it with a `tool_result`. A `server_tool_use` block asks for no such answer, because the API performs the execution internally. The developer can see both the call and its outcome. The outcome arrives as a result block specific to the tool, such as `web_search_tool_result` for web search, placed after the call in the same assistant turn and linked to it by `tool_use_id`.

These calls run inside an agentic loop on the server. If a turn runs for a long time, the API might suspend the loop and respond with `stop_reason: "pause_turn"`. Claude's turn is unfinished at that point. The application lets it proceed by sending a further request that contains the paused response exactly as it was received.